**Q: New to this, so bear with me. If I add the Litmus MCP extension, I still need to run some server myself, correct? Where do I find it?**

Correct. The Litmus MCP extension is a bridge with two ends: Claude Desktop on one side and a Litmus MCP Server on the other. You run that server on your own network, and it is how Claude gets to your Litmus Edge deployment of industrial devices. For the server, the Claude marketplace listing for Litmus MCP directs users to this GitHub repository:

```
https://github.com/litmusautomation/litmus-mcp-server
```

Adding the extension therefore covers only the Claude Desktop side. The connection also depends on having your own Litmus MCP Server running.